When writing a new scheduled deployment (an agent on a recurring cron schedule) for Claude Managed Agents (beta), a developer should turn on async tools for the sessions that it creates. Doing so alters the way a client answers calls. The setting lives on the deployment and reaches each run's session. It is the `async_tools` parameter, passed to `client.beta.deployments.create` in the Python SDK like this:

```python
async_tools={"type": "enabled"},
```